Factors, jurisdictional rules and remedies differ from one IP right to another, so a dispute touching several rights needs a separate triage for each. Consider a rival product launched by an ex-employee, which raises trade secret, that closely copies your product, raising possible patent, packaging copyright and possible trade dress, and that carries your logo, raising trademark. Anthropic's claude-for-legal ip-legal plugin uses that illustration in its `infringement-triage` skill, which tells Claude of multiple rights, "Don't mash them together."